A reader who sees 478 problems in one of Anthropic's SWE-bench Pro comparisons and 463 in another is looking at the effect of offline grading. Where grading containers have no network access, the reference solution fails on 15 of the 478, so those are dropped. The runs graded that way belong to Claude Fable 5.2, and its comparisons use the smaller set. A caution goes with them: the accompanying Claude Opus 5.5 and Claude Fable 5.1 results had network access during grading, so only the problems line up.